**Q: Our Java backend sends Claude both trivial lookups and hard analysis jobs. Is there a way to dial each request toward cheaper or toward better?**

Put two settings on the same `MessageCreateParams` builder. The first is adaptive thinking, the mode in which Claude decides when and how much to think, set with `.thinking(ThinkingConfigAdaptive.builder().build())`; it is recommended for Claude 4.6+ models. The second is an effort level inside `OutputConfig`, passed through `.outputConfig(...)`. Together they are the Java SDK's way to balance cost against quality, and the effort constant can be chosen per request from `LOW`, `MEDIUM`, `HIGH`, `XHIGH` and `MAX`.

```java
OutputConfig.Effort effort = hardJob ? OutputConfig.Effort.HIGH : OutputConfig.Effort.LOW;

MessageCreateParams params = MessageCreateParams.builder()
    .model("claude-opus-5-6")
    .maxTokens(16000L)
    .thinking(ThinkingConfigAdaptive.builder().build())
    .outputConfig(OutputConfig.builder().effort(effort).build())
    .addUserMessage(prompt)
    .build();
```